**I'm new to the Claude API. If I put `speed: "fast"` on every request, will models that can't go fast just ignore it?**

As a rule, they won't. Sending `speed: "fast"` to a model without fast mode support gets you an error back, so apply the setting only to models that offer fast mode on your platform. On a supported model, such as Claude Opus 5.5 on the Claude API, a request that runs at fast speed comes back with `usage.speed` set to `"fast"`.

One exception exists. Claude Opus 4.6 lacks fast mode, yet a request carrying the `fast-mode-2026-02-01` beta header succeeds at standard speed, except on Claude Models on Google Cloud (Anthropic managed), where it returns a `400`.